Suppose a macOS or Linux device can't start its own `ssh` program, no `sshClientPath` names an SSH program, and `sshTransport` has the value `system-openssh`. With that combination, the `ssh` that won't start is the cause to check when a Claude Desktop SSH remote session fails. The error arrives under the title "Ask your IT team to fix the configured SSH program", despite no program path having been configured.